The request field `"compaction": {"type": "summarize"}` turns on on-demand compaction, a beta enabled by the header value `compact-2026-09-04` on the Claude API. It is the append-only form of two patterns. One is background compaction, where a summary is produced while the conversation continues. The other is keep-tail compaction, where older messages are replaced by a summary and recent turns are kept. In this form the thinking in the kept turns stays valid. Model support differs by platform, so treat the form as unavailable for any model that is not documented on the platform in use.